A beekeeping journal app has a Python handler that switches on `body["type"]` whenever a call to its agent fails. Every failure lands in the fallback branch, whatever the cause.

The handler is reading the wrong one of two fields. Claude Managed Agents, a beta API, returns the standard Anthropic API error format:

```json
{
  "type": "error",
  "error": {
    "type": "invalid_request_error",
    "message": "Description of what went wrong"
  },
  "request_id": "req_011CRv1W3XQ8XpFikNYG7RnE"
}
```

At the top level, `type` is `"error"`, which says nothing about the cause. The kind of failure sits one level down in `error.type`, with values such as `invalid_request_error` or `not_found_error`. Beside it, `error.message` describes what went wrong. The fix is short:

```python
kind = body["error"]["type"]
detail = body["error"]["message"]
```

The switch then runs on `kind`, and `detail` goes to the log.